**Persistence of `systemPrompt` customizations**

`systemPrompt` with append and a custom `systemPrompt`, two of the Claude Agent SDK's customization methods, share the same lifecycle. Each lasts for the session only and is scoped to the code session. Both are managed in code and version-controlled with that code, and reusing either elsewhere means duplicating the code. CLAUDE.md and output styles work differently: they persist as files, CLAUDE.md per project and output styles across projects.